**Q: Our organization routes Claude Code cloud sessions to a self-hosted environment, and our code is on Bitbucket. I read that cloning needs GitHub. Does that rule apply to us in the same way?**

The GitHub requirement for cloning is stated for Anthropic-hosted environments, the default infrastructure Anthropic manages. A self-hosted environment is your organization's own, used when a session is routed there. For a repository on another git host in a self-hosted environment, what governs you is the set of requirements for starting a session with the `--environment` flag, so check your setup against those before depending on it. Pull request creation from Claude Code cloud sessions still requires GitHub.